To get a brief from Claude each morning that nobody else receives, you need scheduled work whose output goes only to you. Claude Tag calls scheduled work of this kind a routine. Set the routine up from a direct message (DM) with Claude, and its posts arrive for you alone instead of appearing in one of the team's channels.